One Claude Enterprise chat whose tags can't be read is enough to fail a full page of results from List chats in the Compliance API, even when the other chats on that page are fine. Get chat messages also fails if the tags of the chat it was asked for are unreadable. Client code should handle both situations by retrying with backoff. In each case the response that signals the problem is a 503 error.